Is INC-2002 in Anthropic's oncall-kit repo a real outage?

No. The file `test-fixtures/corpus/threads/INC-2002.md` in the anthropics/oncall-kit GitHub repository is a test fixture, and its heading says so: "INC-2002 — 2026-05-07 (FICTIONAL — test fixture)". It is written as an incident-channel thread, in which a bot posts an alert and a responder works the problem, but the thread is made up. The responder Priya Shah, the date of 2026-05-07, the broken runner image update and the resolution at +41m are all sample data. None of them should be cited as an event that happened at Anthropic or anywhere else.